Claude API compaction addresses two effects of conversation length. It swaps older turns for a summary that Claude writes on the server, which holds the active context down. A smaller active context matters because response quality degrades as a conversation grows. The same swap keeps a long conversation or agent task inside the context window. Both server-side kinds, compaction on demand and compaction at a token threshold, are in beta.